**Q: I assume that if I run the commercial-legal cold-start interview with `--side purchasing`, I have to go through my role, team details and escalation matrix all over again. Is that right?**

No. In the commercial-legal plugin from Anthropic's claude-for-legal repository, the `--side` flag re-runs only Part 2 of the setup interview, the playbook, calibrated to the side you name:

```
/commercial-legal:cold-start-interview --side purchasing
```

The answers go into the `### Purchasing-side playbook` section of your practice profile, while `--side sales` writes to `### Sales-side playbook`. The skill does not re-ask Part 0 (practice setting, role, integrations), Part 1 (team, volume, mix) or Part 3 (escalation matrix). Those three parts are side-agnostic, so they hold whether you are selling or buying.